**Q: I want the stock UIFlow launcher back after installing the buddy apps with m5-onboard. That means restoring `boot_uiflow.py` over `boot.py`, right?**

Not with this bundle. The buddy bundle installed by the m5-onboard skill (from Anthropic's cwc-makers plugin) ships only a `main.py` at `/flash/` and no replacement `boot.py`. The stock UIFlow `boot.py` is never touched, so there is no `boot_uiflow.py` backup to restore.

To revert, delete the bundle's `main.py` from the device's MicroPython REPL (its interactive prompt) and reset:

```python
os.remove('/flash/main.py')
machine.reset()
```

UIFlow's stock launcher takes over on the next boot. If you want a completely fresh start, firmware included, re-run the skill without `--apps`.